Before a planning meeting at an insurance company, project manager Hana has to list every system that takes part when an employee's AI tool reaches an internal server using the company login. Her draft has three entries, and the engineers say some are missing.

The authorization flow in SEP-990, a Final Model Context Protocol (MCP) proposal created on 2025-06-04, has five participants:

- The browser, which carries the redirect and the authorization code.
- The MCP client, which requests and exchanges tokens.
- The identity provider (IdP), where the user logs in and policy is evaluated.
- The MCP authorization server, which validates a token called the ID-JAG and returns an MCP access token.
- The MCP resource server, which answers MCP API calls with data.

Clients opt in to this profile. SEP-990 is a historical record, so the current MCP specification and changelog govern requirements.